A plant controller spot-checked five exported jobs, saw that the file's row count matched its manifest, and asks Claude to mark the whole feed as good.

The custom-connector skill in the Claude for Manufacturing plugin forbids a blanket "verified". Five checked records verify those records, not every mapping. A row count that matches the export's own manifest proves that the file is internally consistent, not that the source query returned everything.

Claude is told to record each kind of check separately: fields an admin confirmed, records sampled and compared (with how many), transforms checked, and completeness reconciled against an independent count from the source system itself. The status line then reads *validated for <scope>* and lists what remains open. For the controller, the scope includes five sampled records, and completeness stays open until an independent count from the source system is reconciled.